A nurse asks Claude about a health care reform proposal ahead of a family dinner where opinions will clash. The answer strikes her as leaning one way, and her instinct is to close the chat and decide AI is no good for politics.

Anthropic's advice is that AI such as Claude can be used for political conversations, with some active steering from the user. Three moves apply here. She can push back when a response feels one-sided: "That seemed to favor one camp. What did you leave out?" She can ask for a more nuanced and balanced approach: "Give me a more balanced treatment of both positions." She can also tell Claude that she is looking for an honest discussion.

All three are ordinary messages typed into the conversation she already has open.